**Readiness checklist: bringing an existing Claude application to Google Cloud**

Work through these checks before pointing an application at Claude Models on Google Cloud (Google managed), which Google runs as part of Agent Platform.

**1. Match your features against the supported list.** It includes the Messages API, prompt caching, thinking, tool use, citations and structured outputs. Two more entries come with conditions. Resumable Messages is supported in beta, and fast mode works only on the models that support it. For a feature not named here, its own documentation page shows whether this offering supports it.

**2. List the tools your application uses.** Tool use on this offering includes six named tools:

- Bash tool
- Browser use tool
- Computer use tool
- Memory tool
- Text editor tool
- Web search tool

Web search is available, but the server-side web fetch, code execution and advisor tools aren't supported.

**3. Confirm that the model exists where you plan to call it.** Regions don't all offer the same Claude models. Search "Claude" in Google Cloud's Model Garden, or consult Google Cloud's "Anthropic Claude models on Agent Platform" page, to see what a region has.

**4. Decide how you will buy capacity.** Pay-as-you-go needs no endpoint check, because the global, multi-region and regional endpoint types all take it. If you want provisioned throughput, find your model in Google Cloud's "Anthropic's Claude on Google Cloud models" documentation. The model's page shows which endpoint types offer it.